Dana, an account director at a design studio, shares a Slack channel with a client's marketing team. She mentions `@Claude` there to get a summary of the feedback, and nothing comes back, not even an error message. In her internal channels Claude replies normally.

The shared channel is a Slack Connect channel, meaning a channel that her Slack workspace shares with another company. Whether Claude Tag answers in one depends on the setting **How should Claude work in channels with guests**, which also governs channels that include guests. Its default value, **Restrict**, explains the silence: Claude doesn't answer in a Slack Connect channel and posts no notice when someone mentions it. Under **Channel only** or **Full access**, Claude answers. Dana needs an Owner of her Claude organization or a Claude Tag admin to change that value.